# Design note: a Claude Code marketplace for users with no git-host account

**Goal.** Let people who have no account on a git host install plugins in Claude Code.

**Two layers to satisfy.** A marketplace has a catalog, `marketplace.json`, and each entry in it names a source from which the plugin is fetched. Reaching the catalog does not imply reaching the sources.

**Catalog layer.** Two hosting forms need no account: a `marketplace.json` URL, and a `directory` marketplace on a shared filesystem. The second suits a team on one network and asks only for read access to the path.

**Source layer.** Users can install only the entries whose sources they can get to.

| Entry source | Works without an account? | Notes |
| :- | :- | :- |
| `archive` | Yes | A zip fetched over HTTPS. It needs network access to the URL and no `git` |
| Public `url` or `git-subdir` with an `https://` URL | Yes | Cloned over HTTPS without credentials |
| Public `github`, or `git-subdir` as `owner/repo` | Yes, with a setting | Users lacking a GitHub SSH key set `CLAUDE_CODE_PLUGIN_PREFER_HTTPS=1` |
| Private `github` repository | No | Fetched with non-interactive `git`, so the install fails |

**Decisions.**

1. Every `archive` entry carries a `sha256` pin, which makes Claude Code refuse a download whose content has changed.
2. Public repositories are listed with `https://` URLs where possible.
3. Setup instructions include `CLAUDE_CODE_PLUGIN_PREFER_HTTPS=1` for any `github` or `owner/repo` entry. The same variable makes Claude Code skip its SSH probe and use HTTPS when a marketplace itself is added as GitHub `owner/repo`.
4. Entries meant for these users never point at a private `github` repository.